An engineer at a manufacturing company asks why Claude can't see a certain workspace in the team's connected wiki. The IT administrator begins drafting a message to Anthropic asking for the access to be opened up.

Anthropic doesn't govern that access. The wiki connector uses IdP-managed auth, the generally available option of Enterprise-managed auth on Claude's Team and Enterprise plans. Under it, Claude relays the authorization that the organization's identity provider (IdP) issues. Access decisions, scoping and the data each connector can reach are governed by the identity provider's policies and the connected service's permissions. The administrator should review the engineer's standing in the identity provider and his permissions in the wiki. Each connector and the identity provider are operated by third parties under their own terms.